**Did Orange's translators actually get a say in choosing Claude, or was it purely an engineering decision?**

They were involved. The manga startup Orange tested the capabilities of various AI models together with professional translators, according to Anthropic's case study. Rei Kuroda, Orange's VP of Studio Localization/Head of International Business, described the outcome this way: "Our existing model couldn't solve several issues, but Claude 3 Opus solved every issue that we had. Our translators were very surprised and strongly recommended Opus for translation." So the model that came out of that evaluation was Claude 3 Opus, and the recommendation for it came from the translators themselves.